**`expires_in` is counted in seconds**

`expires_in` appears in the response when the Claude API accepts an EKS projected service-account token through Workload Identity Federation (WIF), and its unit is seconds. It arrives together with `access_token`, a string whose first characters are `sk-ant-oat01-`. Both fields come back from `https://api.anthropic.com/v1/oauth/token` on a successful exchange, so they are what to look for when verifying a pod's WIF setup directly.